A plant operations manager at a bottling facility has sensor tags in one system, equipment rows in another and message topics in a third, and she wants them to form one picture that both her engineers and AI agents can work with. Browsing the Claude marketplace, she finds the Timebase Atlas plugin at claude.com/marketplace/plugins/timebase-atlas. Its listing calls Timebase Atlas the knowledge model for industrial data and describes it as a knowledge graph. According to the listing, that graph turns tags, rows and topics from across a plant into a model that people and agents can reason over. The page offers an "Add to Claude" link, which opens in a new tab.